**Adding versus removing: the two write operations on RBAC Group members in the Claude API (beta)**

The Claude API's beta organization endpoints cover three operations on the members of an RBAC Group: listing the members, adding a User and removing a User. Listing only reads. The other two change membership, and they are worth comparing side by side.

| | Add RBAC Group Member | Remove RBAC Group Member |
|---|---|---|
| Effect | Adds a User to an RBAC Group | Removes a User from an RBAC Group |
| Method | `POST` | `DELETE` |
| Path | `/v1/organizations/rbac_groups/{rbac_group_id}/members` | `/v1/organizations/rbac_groups/{rbac_group_id}/members/{user_id}` |
| Path parameters | `rbac_group_id` | `rbac_group_id`, `user_id` |

The methods differ, and so do the paths. An add request targets the group's members collection and carries only the group's identifier in its URL. A remove request extends that URL with `{user_id}`, naming the User who is to be taken out.

On one point the two endpoints agree completely. Groups that an identity provider has provisioned carry the source type `"scim"`, and the membership of those groups cannot be modified via the API. That rule is attached to both the add endpoint and the remove endpoint, so neither `POST` nor `DELETE` can alter who belongs to a group of source type `"scim"`.